A monitoring dashboard at a manufacturing company counts gaps in exported Claude conversations and labels them "never recorded." An operations engineer is about to open a ticket about lost data.

That label claims more than the data supports. In the Compliance API's local session transcripts, which cover Claude Enterprise sessions run on users' machines, such gaps arrive with `provenance.type` of `content_unavailable`, `provenance.reason` of `not_captured` and an empty `content` array. The reason means that no content is available for the turn. It does not prove that no record was stored.

Content that Anthropic's data-handling policies withhold from the Compliance API is reported with the same reason, and so are individual turns unavailable for such reasons inside an otherwise captured session. An unusable customer-managed key is the one exception and returns 503 Service Unavailable instead. "Content not available" is the accurate dashboard label.